Thinking tokens are the tokens that Claude uses to reason through a problem before it answers, and on Claude Platform they are billed. The Claude API response reports them, so an application can see how many a request used. A tool loop adds another billing rule: thinking from earlier requests of the same assistant turn stays in the context on every model and is billed as input.